Aisha maintains a wholesale ordering server for florists. Carts disappear after a day without activity, and she explained this carefully on her help site, yet nothing that the connected assistant receives ever mentions the limit.

Her carts are identified by state handles, strings that a Model Context Protocol (MCP) creation tool returns and later tools accept. SEP-2567 (created 2026-03-11, status Final) recommends stating the durability policy in the description of the `create_*` tool, because a policy written only in server documentation is not visible to the model. In the description, the model sees it when deciding to create state. Aisha can give `create_basket` this wording:

```
returns a basket_id; baskets expire after 24h idle
```

The policy needs stating because handles outlive connections by design, so "the state lasts until the connection closes" no longer applies. The recommendation is non-normative.